# How to seed Claude Code self-hosted sessions from a Kubernetes ConfigMap

A self-hosted environment (public beta, Team and Enterprise plans) runs Claude Code cloud sessions on your own infrastructure through a runner process. Each session's config directory is seeded from a snapshot of the runner's host config directory, which is `~/.claude` unless `SELF_HOSTED_RUNNER_HOST_CONFIG_DIR` names another path. On Linux, with Claude Code v2.1.339 or later, that content can come from a Kubernetes ConfigMap or Secret.

1. **Choose the mount point.** Mount the volume read-only at the host config directory itself, or at or below a Claude Code folder inside it, such as `hooks/` or `skills/`.
2. **Set the file mode for hooks.** When the volume holds hook scripts, set `defaultMode: 0755` on it.
3. **Leave credentials out.** Sessions can read the volume's files, whether it is a ConfigMap or a Secret.
4. **Put fleet-wide hooks and rules in `settings.json`.** The runner seeds the host's `~/.claude/settings.json` into every session, so its hooks and permission rules apply whichever directory a session starts in.
5. **Anchor the paths.** In that file, write `Read` and `Edit` rule paths as `//` absolute or `~/` home-relative patterns. Any other pattern anchors at the settings source or the current directory.
6. **Restart after changes.** The runner captures its snapshot once at startup, so later edits take effect only after a restart.

The host file may also contain a bare file-tool rule such as `"Edit"`. A repository-committed settings file should not, and should scope the rule to the workspace:

```json
{
  "permissions": {
    "allow": ["Edit(/**)"]
  }
}
```

In repository-committed settings, the single leading slash is relative to the project root.